Who said yes? A coworking space's agent can unlock the loading door through a custom function, and the developer wants it opened only after the front desk agreed in this very program.

In Claude Managed Agents sessions with async tools (`async_tools={"type": "enabled"}` at creation), the agent writes scripts that call its tools. A script holding a Developer API key or a Claude API access token can confirm its own call, so the agent shouldn't be given one. A Python client adds a local check: it puts the ID of each call that it allowed into an `approved` set, and refuses any `ask` call missing from that set. The refusal goes back as an error result, so someone else's confirmation never makes this client run the tool.

```python
try:
    if call.evaluated_permission == "ask" and call.id not in approved:
        raise PermissionError("this client didn't approve the call")
    text, is_error = run_custom_tool(call) or "(no output)", False  # your own code
except Exception as error:
    text, is_error = f"{call.name} failed: {error}", True
```